**Specific figures and stated expectations**

A phrase like "strong revenue growth" is what an earnings preview should avoid, and an actual revenue amount with its year-over-year change, as in the illustrative "$52.4B revenue, up 5.2% y/y", is what belongs in its place. Precise figures go together with a second instruction: commit to a position. Because a preview is meant to do more than summarize, it says what is expected from the company's report, which items matter and the reasons, with data supporting each opinion. Both guidelines are addressed to Claude in earnings-preview-single, a skill of the partner-built S&P Global plugin in anthropics/financial-services.